**PHPStan flags `'role'` in my message arrays, yet the code runs. Why?**

*The arrays use a `Role` enum case. This began with our upgrade to Claude API version `2026-10-21`.*

An array whose `'role'` holds a `Role` case keeps working in the Claude PHP SDK for that API version, but PHPStan now reports it. Writing the string clears the report:

```php
['role' => 'user', 'content' => 'Hello, Claude']
```

Look at your `withRole()` calls too, since they are stricter. That method accepts only the string now, and PHP throws a `TypeError` when it gets a `Role` case. When a message needs a different role, build the class for that role, such as `AssistantMessageParam::with('Hello')`.